Local media, meaning the user's own video and audio, should wait until the session join has succeeded, according to the Android Video SDK join pattern in the partner-built Zoom plugin from the anthropics/knowledge-work-plugins repository. Its Kotlin function `joinVideoSession` follows this advice by calling `videoSdk.joinSession(...)`, verifying the outcome with `check(joinResult.isSuccess) { "Join failed" }`, and starting media only after that. Video goes first and audio follows, through these two calls:

```kotlin
videoHelper.startVideo()
audioHelper.startAudio()
```